**Q: We moved our collector to a new hostname, updated the URL on our telemetry destination with the Anthropic Terraform provider, and now `header_names` is empty. What happened to our auth header?**

A: The API removed it. When you change the scheme, host or port of an `anthropic_telemetry_destination`'s `endpoint_url`, you must change `headers_wo_version` in the same apply, or replace the resource with `terraform apply -replace`. If you do neither, the API removes all headers from the destination and `header_names` reads back empty.

The provider does not send the headers again until `headers_wo_version` changes. To restore them, set `headers_wo_version` to a different number and apply, and the provider sends the headers configured in `headers_wo`.